The Wyndham Hotels and Resorts plugin for Claude supports hotel searches by destination, budget, travel dates, local attractions and more. Users phrase the request the way they naturally talk. The plugin's Claude marketplace listing says that they then get personalized recommendations tailored to their needs.